# How to Plan with Opus and Execute with Sonnet in Claude Code

Claude Code lets you change models in the middle of a session without losing the conversation. That makes a common pattern possible: one model plans a change and a cheaper model carries it out.

**1. Check which model you are on.** Do not assume a particular starting model, because the default in Claude Code depends on how you signed in and on your organization's settings. Run:

```
/model
```

The command shows the current model and the models your account can use. Names, versions and availability shift over time, so trust what `/model` shows over any list you remember.

**2. Plan with Opus.** If Opus is not already selected, switch to it from `/model`. Opus is the recommended starting point for most coding, and it brings deeper reasoning to harder problems such as architectural decisions, difficult debugging and large refactors that cut across a codebase. Describe the change and work out the approach together:

```
We need to move error handling out of each route and into one shared layer. Propose a plan.
```

**3. Switch to Sonnet.** When the plan is settled, run `/model` again and select Sonnet. The conversation carries over, so the plan that Opus wrote is still in the session. Opus uses meaningfully more of your quota, which is the reason to consider leaving it once the remaining steps are routine.

**4. Execute.** Ask Sonnet to carry out the plan step by step. If a difficult bug appears along the way, `/model` can be run at any time to return to Opus within the same conversation.